**Giving users something to read while Claude thinks**

A tutoring app built on the Claude API asks Claude to work through a geometry problem with thinking turned on. The developer would like the student to follow a summary of Claude's reasoning piece by piece as it comes in, and to see the solution afterward. Claude Platform supports that sequence of a live summary followed by the answer. The technique is called streaming thinking summaries, and it is open to applications that use thinking.